Connection settings for a subtitle-translation service live in a small helper: a connect deadline, a cap on the connection pool, a retrying transport, and a fake transport for tests. The developer wants to know which of them survive the move of the `anthropic` Python SDK from 0.x to 1.x.

All of them keep their shape, but each must come from a different package. SDK 1.x uses `httpx2`, the maintained fork of `httpx`, so `Timeout`, `Limits`, `HTTPTransport(...)`, `AsyncHTTPTransport` and `MockTransport` objects given to the SDK have to be the `httpx2` versions. Code that still passes the `httpx` ones is a breaking point of the upgrade.

```python
import httpx2
from anthropic import Anthropic, DefaultHttpxClient

client = Anthropic(
    timeout=httpx2.Timeout(60.0, connect=5.0),
    http_client=DefaultHttpxClient(transport=httpx2.HTTPTransport(retries=1)),
)
```

A bare number such as `timeout=30.0` needs no change.